# Discovery in the Model Context Protocol: `server/discover`

The Model Context Protocol (MCP) specification, version 2026-07-28, defines a method named `server/discover`. Through it, a client can ask a server three things before it sends any other request: which protocol versions the server supports, which capabilities it offers, and what its identity is.

The obligation is uneven. Every server MUST implement `server/discover`, but no client is required to call it. A server author therefore has to build the method, and a client author decides whether it is worth using.

The request is a JSON-RPC message whose `params` hold only the standard `_meta` object, with no other body parameters. In the example below, `_meta` states the protocol version, the client's name and version, and the client's capabilities:

```json
{
  "jsonrpc": "2.0",
  "id": "discover-1",
  "method": "server/discover",
  "params": {
    "_meta": {
      "io.modelcontextprotocol/protocolVersion": "2026-07-28",
      "io.modelcontextprotocol/clientInfo": {
        "name": "ExampleClient",
        "version": "1.0.0"
      },
      "io.modelcontextprotocol/clientCapabilities": {}
    }
  }
}
```

A server that offers tools and resources might answer as follows, reusing the request's `id`:

```json
{
  "jsonrpc": "2.0",
  "id": "discover-1",
  "result": {
    "resultType": "complete",
    "supportedVersions": ["2026-07-28"],
    "capabilities": {
      "tools": {},
      "resources": {}
    },
    "_meta": {
      "io.modelcontextprotocol/serverInfo": {
        "name": "ExampleServer",
        "version": "1.0.0"
      }
    },
    "instructions": "This server provides weather and resource utilities.",
    "ttlMs": 3600000,
    "cacheScope": "public"
  }
}
```

The three things the client asked about each have a place in this reply. Versions appear in `supportedVersions`, capabilities in `capabilities`, and identity under the `io.modelcontextprotocol/serverInfo` key of the result's `_meta`.